**Working the queue of members who want a higher limit**

When members of a Claude Enterprise organization ask for a higher cap on usage credit spending, their requests form a queue for an admin to resolve. The admin lists the queue with `GET /v1/organizations/spend_limit_increase_requests` and opens one entry with `GET /v1/organizations/spend_limit_increase_requests/{id}`. The decision is then sent as `POST /v1/organizations/spend_limit_increase_requests/{id}/approve` or `POST /v1/organizations/spend_limit_increase_requests/{id}/deny`. Those four calls form the spend limit increase requests resource of the Claude Enterprise Admin API, which is in public beta and needs an Enterprise plan with usage credits enabled.